The Claude API's beta `regenerate_signing_secret` call for an organization webhook endpoint can be made with curl as a POST that has no body. `Content-Length: 0` marks the empty body, and the API key is sent as a bearer token.

```bash
curl https://api.anthropic.com/v1/organizations/webhooks/$WEBHOOK_ENDPOINT_ID/regenerate_signing_secret \
    -X POST \
    -H 'Content-Length: 0' \
    -H 'anthropic-version: 2026-10-21' \
    -H 'anthropic-beta: webhooks-2026-10-07' \
    -H "Authorization: Bearer $ANTHROPIC_API_KEY"
```

Running it invalidates the old secret immediately, and only this response contains the new one.